**Why does my Python agent crash with "JSON message exceeded maximum buffer size of 1048576 bytes"?**

That's a `CLIJSONDecodeError` from the Python Agent SDK. The SDK runs Claude Code as a subprocess, and it raises this error when a single message coming back from Claude Code is longer than the `max_buffer_size` option allows. The full text looks like this:

```text
Failed to decode JSON: JSON message exceeded maximum buffer size of 1048576 bytes...
```

The number in the message is the default for `max_buffer_size`, 1,048,576. Despite the word "bytes" in the error, the limit counts characters. It applies to one message at a time, so look for one oversized tool call or tool result, and raise `max_buffer_size` in `ClaudeAgentOptions` to let it through.